**How to pick one computer use model for both Amazon Bedrock and Microsoft Foundry on Azure**

Suppose a product ships on Amazon Bedrock and on Microsoft Foundry (hosted on Azure), and its maintainers want a single model for the computer use tool, Claude's screenshot, mouse, and keyboard control of a desktop.

1. **Write down the Azure-hosted Foundry models.** Computer use is available through the Messages API for Claude Opus 5.5, Opus 5, Opus 4.8, Sonnet 5.6, Sonnet 5.5, Sonnet 5, and Haiku 5.5. Claude Haiku 4.5 is the sole beta model.
2. **Write down the Amazon Bedrock models.** The tool is available through the Messages API for Claude Opus 5.5, Opus 5, Opus 4.8, Sonnet 5.5, Sonnet 5, Haiku 5.5, Fable 5.1, Fable 5, Mythos 5.1, and Mythos 5. Claude Opus 4.7 and Claude Haiku 4.5 are in beta. Amazon Bedrock (bedrock-runtime) has a different list and is outside this comparison.
3. **Keep the overlap.** Six models are available on both: Claude Opus 5.5, Opus 5, Opus 4.8, Sonnet 5.5, Sonnet 5, and Haiku 5.5. Claude Sonnet 5.6 drops out because it is on the Foundry list only, and the Fable and Mythos models drop out because they are on the Bedrock list only.
4. **Account for beta models.** Claude Haiku 4.5 is in beta on both and requires the beta header `computer-use-2025-01-24`. Claude Opus 4.7 is on the Bedrock list only and requires `computer-use-2025-11-24`. That header is also the one for Claude Opus 4.6, Claude Sonnet 4.6, and Claude Opus 4.5, none of which is on either list.